Take a Claude Managed Agents job that turns a set of files into charts and never consults a website. Its search and fetch tools, `web_search` and `web_fetch`, should be off. A developer looking for that switch in the environment's `networking` block is in the wrong place, because it belongs to the agent toolset. Each tool has a `configs` entry there, which is also where the `allowed_domains` and `blocked_domains` lists go. Writing `enabled: false` on that entry turns the tool off.